# MCP pre-review

A pre-review is an early discussion of a Model Context Protocol (MCP) proposal that takes place before the proposal is complete. It covers the proposal's direction, its dependencies and major concerns. A working group lead or a Core Maintainer can request one. Pre-review gives authors feedback, but it does not approve the proposal and does not reserve a place for it in a specification release.